**How to Scan Overnight Developments with the morning-note Skill**

The morning-note skill, part of the earnings-reviewer plugin in Anthropic's anthropics/financial-services repository, starts each note with a step called Overnight Developments. In it, Claude scans the coverage universe, the set of companies the analyst covers, in three categories.

**1. Check Earnings & Guidance.** Find out whether any coverage company reported overnight or pre-market. Record earnings surprises as a beat or miss on revenue, earnings per share (EPS) and key metrics. Note whether guidance was raised, lowered or maintained.

**2. Check News & Events.** Look for five kinds of item:
- merger and acquisition (M&A) announcements or rumors
- management changes
- product launches or regulatory decisions
- analyst upgrades or downgrades from competitors
- macro data or policy changes affecting the sector

**3. Check Market Context.** Review overnight futures and pre-market moves, the performance of sector exchange-traded funds (ETFs), relevant commodity or currency moves, and the key economic data releases due that day.

**4. Separate and rank what turned up.** The skill tells Claude to distinguish actionable events, such as earnings and M&A, from noise, such as minor analyst notes and non-events. The most important item goes first so that the headline is not buried.

**5. Attach a view.** A list of findings is not enough. In the skill's words, "morning notes that just summarize news without a view are useless," so Claude is told to be opinionated when it writes up the scan.